The projects environment picker in Claude Desktop was changed in v1.21459.0 (2026-07-14) for third-party (3P) deployments. From that version, it respected an organization policy that hides Anthropic-managed environments, so an organization with that policy in place had those environments hidden in the picker as well.